# Decision guide: how much should Claude Code do without asking?

Claude Code acts through tools. A tool is a capability Claude can invoke, such as reading a file, editing, running bash or searching the web. Permissions are the rules that decide which actions go ahead without a question, and the permission mode sets the overall posture.

**Do you want to see the approach before anything changes?** Choose plan mode. It is read-only: Claude explores, explains and proposes, but edits no files and runs no commands. Toggle it with Shift+Tab, or type `/plan`, optionally followed by a task description.

**Do you want to approve most steps yourself?** Choose manual mode. Claude asks before most actions that edit files, run commands or reach the network.

**Do you trust the direction and find that confirming each diff slows you down?** Choose Accept Edits mode, also toggled with Shift+Tab. File edits are approved automatically for the rest of the session. The approval does not extend to other actions, so a shell command still prompts you.

**Do you want Claude to work without routine prompts?** Choose auto mode, in which a classifier checks actions such as shell commands and network requests. New terminal and VS Code sessions start in auto mode by default, so you need to switch if you want one of the other modes.

**Does one project need different rules?** Adjust permissions per project with `/permissions`, which views or changes which tools require approval, or adjust them in settings.

To check what Claude actually did, read the transcript, where each tool call appears. Shortcuts vary slightly by terminal and IDE, and pressing `?` in a session lists the exact ones for your environment.